The `anthropic` gem is the Anthropic Ruby SDK, a library that gives Ruby applications access to the Claude API. It works in any application running Ruby 3.2.0 or higher. Installation goes through Bundler, with a single command that adds the gem to the application's `Gemfile`:

```bash
bundle add anthropic
```